**Rollout runbook: Security posture comments while you adopt customer-managed encryption keys**

Use these steps when an organization sets up customer-managed encryption keys (CMEK) and also records attestations, its statements about security controls, on the Security posture page in claude.ai. Each attestation has fields (such as the control, the value, and the attesting account) and can have a comment, the written answer saved with it.

1. **Know the scope.** Your key encrypts comments. Anthropic stores the fields too, but they are not encrypted with your key.

2. **Track two moments, not one.** Setting up the key and the key taking effect can happen at different times, because the key might not take effect right away.

3. **Sort comments by the second moment.** Any comment saved before the key takes effect stays under Anthropic's key. That group includes comments from before setup and comments saved in the gap between setup and the key taking effect.

4. **Leave your retention expectations unchanged.** CMEK affects how comments are encrypted and does not shorten how long fields or saved comments are stored. The same holds for zero data retention (ZDR) for Claude Code, under which Anthropic stores both parts, and for a HIPAA-ready Enterprise plan.

5. **Record what ends storage.** Fields and comment remain until someone clears the attestation, or until Anthropic deletes them together with the organization. Note the exception as well: when an error occurs during a clear or a replacement, the comment might remain stored.